A QA engineer wraps Claude Code in a script and pulls the answer out of its text with fragile pattern matching. A colleague building a progress display has the opposite complaint: she wants to see activity during the run rather than wait for the end.

The `--output-format` flag of Claude Code serves both scripted cases. For the QA engineer, `json` gives a single result object to parse:

```bash
claude -p "Check the links in README.md." --output-format json
```

For the progress display, `stream-json` together with `--verbose` streams events as they happen:

```bash
claude -p "Check the links in README.md." --output-format stream-json --verbose
```

Both commands use `-p`, which runs Claude Code once and exits. The choice depends on whether the script needs one final result or a live feed of events.